# Decision guide: hold a `wait` call or answer it now?

With async tools on the Claude Messages API (available on models that support them), slow tools run in the background, and Claude can call a wait tool when it needs their outcome. Anthropic's Python example declares that tool last in `tools`:

```python
MAX_WAIT_SECONDS = 600

{"type": "wait_20261101", "name": "wait", "max_wait_seconds": MAX_WAIT_SECONDS}
```

*Holding* a wait call means leaving it unanswered for a while. Two questions tell your loop whether to do that.

**Does the response call another tool besides `wait`?** If so, answer every call immediately. A hold would delay the first result of the other tool.

**Is a call running?** If `wait` is the only tool called and nothing is running, answer immediately. If something is running, hold the wait call until a running call finishes or the time limit passes. Then send one message that contains both the answer to the wait call and the late results, which are the final results of background calls that finished.

## How long to hold

```python
calls = [block for block in response.content if block.type == "tool_use"]

limit = 0
if all(call.name == "wait" for call in calls):
    limit = MAX_WAIT_SECONDS
    for call in calls:
        timeout = call.input.get("timeout_seconds")
        if isinstance(timeout, int):
            limit = min(limit, timeout)
```

The ceiling is the value declared as `max_wait_seconds`. An integer `timeout_seconds` in a wait call's input can lower it, and the smallest one wins.

| Calls in the response | `limit` |
| --- | --- |
| `wait` with no `timeout_seconds` | 600 |
| `wait` with `timeout_seconds` 120 | 120 |
| `wait` with `timeout_seconds` 900 | 600 |
| Two `wait` calls, with 30 and 90 | 30 |
| `wait` plus another tool | 0 |